AI Search Visibility is a feature of the Ubersuggest plugin for Claude. The plugin's marketplace listing says it lets a user see how their brand appears in the answers given by AI assistants, and that it comes with visibility reports on a per-prompt basis. Tools listed for the Ubersuggest plugin include `brand_config`, `brand_prompts` and `brand_visibility_overview`.